Devon, an operations manager at an insurance broker, opened the Claude Enterprise settings intending to fix spending limits first, then realized he had no teams defined to attach them to. His problem is one of sequence. Every Claude Enterprise rollout answers the same five decisions, and they should be made in this order:

1. Structure & Identity: organizations and groups.
2. Access: surfaces (the places members use Claude) and connectors per group.
3. Governance: who builds and shares customizations.
4. Spend: where caps sit and who owns escalation.
5. Visibility: what is measured and how long data is kept.

Each decision scopes the ones after it. Caps attach to groups, so Devon needs to settle Structure & Identity, then Access and Governance, before he returns to Spend.